**Q: Quick one for .NET people: what is the advisor tool's class called, date suffix and all?**

The full name in the Claude API C# SDK is `BetaAdvisorTool20260301`. The advisor tool is a beta feature, which decides how the rest of the request is written. Calls go to the beta endpoint, `client.Beta.Messages.*`, for example `client.Beta.Messages.Create(...)`, and not to `client.Messages.*`.

The `BetaTool*` types and other beta request types come from this import:

```csharp
using Anthropic.Models.Beta.Messages;
```

Watch out for `MessageCreateParams`, which exists in both the beta namespace and `Anthropic.Models.Messages`. A request that includes `BetaAdvisorTool20260301` uses the version from `Anthropic.Models.Beta.Messages`, matching the beta client path.